While preparing a refactor, Omar has Claude Code hand pieces of work to helpers. One helper only lists files that import an old module, and another traces a tricky concurrency bug. He wants the two to run at different effort levels, and writing "think hard" into the task text felt like guesswork.

These helpers are sub-agents, which Claude starts with the Agent tool. Claude Code 2.1.292 (October 6, 2026) added an `effort` parameter to the Agent tool, so Claude runs a sub-agent at the effort level the user asks for. Omar states the effort level he wants for each sub-agent in his request, and Claude passes it through the `effort` parameter when it calls the Agent tool. He needs 2.1.292 or later, which `claude --version` confirms.